**Q: Labor and burden rates are sensitive, so I assume the Claude for Manufacturing plugin stores them and never shows them to anyone, like a password. Right?**

No. The plugin, which lives in Anthropic's claude-plugins-official GitHub repository, uses these commercial rates and displays them on internal artifacts. Its shared file `secret-config.md` describes the values as "used and displayed," not hidden. The reason is the `quote-build` skill: its whole worth is that an estimator can see the cost basis of a quote and defend it. A burden (overhead) rate has to be multiplied by hours, and the result has to be shown. A write-only rate would break the skill. What the plugin controls is the audience, so the rates show up internally and stay out of anything a customer sees.